**Claude Code message: "This sign-in renews at https://platform.claude.com"**

`This sign-in renews at https://platform.claude.com, even with ANTHROPIC_BASE_URL set. Allow it on your network` is a Claude Code message for users who signed in without an API key. It means Claude Code can't reach `platform.claude.com`, the host where it renews that sign-in regardless of the LLM gateway address in `ANTHROPIC_BASE_URL`. The primary fix is to allow `platform.claude.com` on the network. Where that can't be arranged, set a credential that your gateway accepts so that it overrides the sign-in.